**My eval prints one percentage. What else should come out?**

*The script runs our Claude app on the test inputs, grades them, prints something like "score: 78%" and exits. Feels thin.*

Two pieces are missing. A complete eval runner does five jobs: it loads the inputs, runs the app against each one, grades each output, writes per-case results to disk and prints a summary line. Yours skips the per-case results, so add those.

The summary line also needs a confidence interval beside the headline score. A bare 78% can't tell you whether a different number on the next run reflects a real change. The interval is what lets a reader separate signal from noise.